Enterprise Frontier Safeguards (EFS) had been in development with over 100 customers, including a quarter of the Fortune 100, according to Anthropic's announcement of December 17, 2026. Until that date, EFS zero data retention applied only to a company's internal use of Claude. Anthropic named Blitzy, Grok Build, and Harvey as examples of customers that had been working in private beta to bring it to their own customers.